**Q: Can I feed settings to Claude Code through a named pipe, with `--settings` pointing at the FIFO?**

No. When the `--settings` path isn't a regular file, Claude Code rejects it the same way it rejects an oversized file, by exiting with code 1 at startup. A device, FIFO, or socket gives this message, followed by the path:

```text
Error: Cannot use settings file (Not a regular file (device, FIFO, or socket))
```

Pointing the flag at a directory fails too, and the error reports an `EISDIR` reason. Write your settings to an ordinary JSON file under 2 MiB and pass that file's path to `--settings`.